**Who owns the CWE name, and what copyright line does the Claude Security plugin carry for it?**

CWE, short for Common Weakness Enumeration, is a trademark of The MITRE Corporation. The third-party notices of the Claude Security plugin for Claude Code, kept in `plugins/claude-security/NOTICE.md` in the anthropics/claude-plugins-official repository, reproduce MITRE's copyright designation: "Copyright © 2006–2026, The MITRE Corporation." The line is there because the plugin carries data derived from the CWE catalog, Version 4.20, and the CWE Terms of Use authorize a copy only if it reproduces MITRE's copyright designation and the license.